**`available_on_other_model`: how to retry**

`available_on_other_model` is the `stop_details.resumption.type` value that says another model can take over a turn Claude refused. It applies to Claude API requests that enable Resumable Messages (beta header `resumption-2026-10-08`). Send the request again within 5 minutes and make these changes:

1. Set `resumption.token` to the token found in `stop_details.resumption`.
2. Set `model` to a model that a fallback credit retry allows.
3. Leave `fallbacks` out of the request.

The retry also requires choosing whether `messages` includes the turn's complete blocks.